**Q: I assumed every application Claude controls needs its own custom tool definition. Is there anything more general on Claude Platform?**

There is. Anthropic's computer use tool is the all-in-one option, and it subsumes most other tools by operating an entire desktop. Claude receives screenshots and responds with mouse and keyboard actions, so it can drive any application a human can, with no per-app integration. The `tools` array looks like this:

```json
{
  "tools": [{ "type": "computer_toolset_20260801" }]
}
```

Use it for arbitrary GUI interaction that more specific tools can't reach. That generality has a cost: computer use is also the slowest option, so a narrower tool is preferable whenever one covers the job.